**Beyond the two biggest categories, how did the rest of the leaders rank in Anthropic's Claude Cowork sample?**

Six categories followed business process and operations (33.4%) and content creation and copywriting (16.4%) in Anthropic's sample of Claude Cowork sessions from May 11–31, 2026:

- Software development: 8.7%
- DevOps and infrastructure: 7%
- Research and intelligence: 6.4%
- Data analysis and business intelligence: 5.8%
- Document processing and extraction: 4.1%
- Sales and revenue operations: 4%

Each figure is a share of sampled sessions, not an absolute volume. Software development came third, at a little over half the share of content creation and copywriting.